A former sales director, newly hired into a research team, is asked to write about who buys from a company and how it reaches them. He knows selling well but has never arranged it for investors.

The Customers & Distribution part of the report template in the initiating-coverage skill, from Anthropic's anthropics/financial-services repository, lists what to cover. Under Customer Base, it asks for the total number of customers, the segments (Enterprise, Mid-Market, SMB, meaning small and medium businesses), a geographic breakdown, and customer case studies or testimonials.

Under Go-to-Market Strategy, it asks for sales channels such as direct and partner, the sales cycle and CAC (customer acquisition cost), key partnerships for distribution, and marketing strategy. He can draft the first list to describe the buyers and the second to describe the route to them, within the 2-3 pages the template allots.